ZDR eligibility, meaning whether a Claude product or feature can be used under Anthropic's zero data retention arrangement, is most current in two places: your contract terms and your Anthropic account representative. Published lists show what legacy zero data retention (Legacy ZDR) does and does not cover, and the feature eligibility table lists coverage for API features. For the most up-to-date answer, though, Anthropic directs customers to the contract or the representative.